**To keep things tidy, can I join the output of several bash commands into one big result for Claude?**

Keep the outputs separate. When a Claude API response contains several `tool_use` blocks for the bash tool, each block receives exactly one `tool_result` of its own, linked by `tool_use_id`, which is the `id` of the block it answers. What you do combine is the delivery: all the results go back together in the next `user` message. Run the commands in order in the same session and collect them in a list. In Python, inside your loop over `response.content`, with `result` holding that call's output:

```python
tool_results.append(
    {"type": "tool_result", "tool_use_id": content.id, "content": result}
)
```

The finished `tool_results` list becomes the `content` of that single `user` message.